**Where a sandboxed Windows tool writes its caches**

A tool running inside the sandbox on Windows puts its caches under the sandboxed process's own `TEMP`, `TMP`, `APPDATA`, `LOCALAPPDATA`, `HOME` and `USERPROFILE`. Those variables remain the process's own even when parts of the real user's profile have been opened for reading. The `filesystem.allowWrite` setting still decides where commands may write. The feature that opens the profile this way is the user-profile read grant of the Anthropic Sandbox Runtime (srt) Windows alpha, and it never confers write permission.